# Annotated script: verifying and parsing the ZDR eligibility CSV in Python

This script uses the Claude API's beta eligibility list requests to load the file that tells a platform which end customers may qualify for zero data retention (ZDR).

```python
import csv, hashlib
import anthropic

client = anthropic.Anthropic()
version = client.beta.user_profiles.eligibility_lists.list(
    policy="efs_edc_20261119", limit=1
).data[0]

file = client.beta.user_profiles.eligibility_lists.download(version.id)
file.write_to_file("eligibility_list.csv")

raw = open("eligibility_list.csv", "rb").read()
if (len(raw) != version.file.size_bytes
        or hashlib.sha256(raw).hexdigest() != version.file.sha256):
    raise SystemExit("Mismatch: download the whole file again")

with open("eligibility_list.csv", newline="") as f:
    rows = [
        (r["legal_name"], [d for d in r["domains"].split(";") if d])
        for r in csv.DictReader(f)
    ]
```

**The integrity check** precedes any use of the data. If size or hash disagrees with `size_bytes` or `sha256`, the entire file is fetched again. Repeated attempts have a ceiling: five downloads per minute per organization, then a 429 and a 60-second wait. A 404 on the download calls for looking up the newest ID again, a 403 on either request points to a credential below the developer role, and a 503 is retried.

**The parsing** follows the format: a header row, then `legal_name` and `domains`. The split on `;` handles multiple domains, and the filter handles companies with none.

**The comparison** runs locally, with code like this or the account team's matching script, and no end-customer names go to Anthropic for this check. A lookup hit isn't a verdict. After a domain match, the listed legal name must be the company that has the agreement with you; if it isn't, the list doesn't make that customer eligible. After a name-only match, you verify that identity. A company with no match can be tested against criteria Anthropic approved in writing and should be checked again on the next version.